Vim users who like typing `jj` instead of reaching for Escape can set that up in Claude Code's vim mode, but not in `~/.claude/keybindings.json`. The keybindings file has no power to remap vim keys. A two-key sequence typed in INSERT mode is mapped to Escape through a separate setting, and its name is `vimInsertModeRemaps`.